**Q: Portfolio-monitoring skill, anthropics/financial-services: how many steps, and in what order?**

There are four steps. The skill, part of the valuation-reviewer agent plugin in Anthropic's repository, starts with ingesting the portfolio company's financial package. Second comes KPI extraction and variance analysis, where key performance indicators are pulled out and measured against budget. Third is flag and summarize, which assigns Green, Yellow or Red status and produces a concise summary. Trend analysis is the fourth step, and it applies if multiple periods are provided. The skill's own headings for them are "Ingest Financial Package", "KPI Extraction & Variance Analysis", "Flag & Summarize" and "Trend Analysis".